**`result.result`? Is that a typo in the Claude batch examples? TypeScript newbie here.**

It's correct. Each item that you get from the Message Batches API results in TypeScript has two parts, and the loop variable is often named `result`, which produces the doubled word. `result.custom_id` is the identifier that you gave the request when you created the batch, so it tells you which request this item belongs to. `result.result` is the outcome, and its `type` is one of four values: `"succeeded"`, `"errored"`, `"canceled"` or `"expired"`. A different variable name makes the structure easier to read. Here `client` is an `Anthropic` client and `messageBatch` is what `create` returned:

```typescript
for await (const item of await client.messages.batches.results(messageBatch.id)) {
  console.log(`${item.custom_id}: ${item.result.type}`);
}
```